One model string can stay put when a Claude Fable 5 deployment moves from Microsoft Foundry to Google Cloud, whether the Claude Models on Google Cloud offering is Google managed or Anthropic managed. It also carries over to Claude Platform on AWS and to the Claude API itself. Only Amazon Bedrock and Amazon Bedrock (bedrock-runtime) call for a prefixed form. The shared string is:

```
claude-fable-5
```